One failed task on the Claude API produces a chain of costs: first its own tokens, next the retry, and finally whatever the failure causes downstream. A comparison of two Claude models on a typical task misses this, because the bill turns on the tasks the cheaper model gets wrong. The fix is to price the tail, which means testing candidate models on the hardest tenth of your tasks.